**Field guide: five values that settle a failed Claude Plugins API upload**

The Plugins API stores plugin files through Create a plugin and Create a version. When one of those uploads fails ambiguously, these values reveal what happened.

**`latest_version_id`** is a plugin field that names its newest version. Record it before calling Create a version, because the saved ID marks the line between versions that already existed and versions that arrived afterwards.

**`created_by`** says who made a plugin or a version. The object is yours when this field is an `api_actor` with your key's `api_key_id`. An earlier upload made with the same key shows that ID.

**`release_notes`** belongs to a version. To use it as evidence about a whole plugin, follow the plugin's `latest_version_id` and read the notes on that version, then compare them with what you uploaded.

**`details.plugin_id`** can appear in a `409 plugin_name_taken` response to a resent Create a plugin request. It identifies the plugin holding the name, which is not necessarily one you made. Get that plugin and continue with it only when two conditions hold: it is yours, and its `created_at` is not earlier than your first attempt. Leave some tolerance in that comparison, since your clock and the server's can differ.

**`x-should-retry`** is a response header. On an upload that ended in a `5xx`, a value of `false` cautions only against repeating the request unchecked. You still run the stored-upload check for either endpoint, and for Create a plugin that check is sending the create again.

These checks are reads, so the key needs a read scope as well as `write:plugins`.